**Am I right that the WeInc plugin for Claude can put my site on my own domain, not only on the link it gives me?**

Yes. WeInc's listing in the Claude marketplace says that, besides putting a site online, the plugin lets you check and connect your own domain. The component for this is `own-domain`, intended for when a user wants their site on its own address. The sample requests show its range: "get a domain", "is this name available", "use my own domain", "put my site on mybusiness.com" and "I want a proper link". So asking whether a name is free and asking to use your own domain both fall under `own-domain`.